Before the holidays, a developer at a used-car marketplace searches the listing-checker repository for `20251101`. She updates two hits, sees no more results, and closes the migration ticket. A nightly job that names `claude-opus-4-5` never showed up in the search.

That job is still exposed. On November 23, 2026, Anthropic scheduled Claude Opus 4.5 to retire on the Claude API on January 22, 2027, and the retirement covered both of its IDs: `claude-opus-4-5-20251101` and `claude-opus-4-5`, which is the same model's ID without a date. After retirement, the Messages API answers requests for the model with a 404 `not_found_error`.

Searching for `claude-opus-4-5` catches both spellings. Each hit needs to change before January 22, 2027, to `claude-opus-5-6`, or to `claude-opus-5-5` if the organization can't meet Claude Opus 5.6's data retention requirement.